A finance partner named Gareth wants to see roughly how much each person's use of Claude Desktop costs, and so far he has been guessing from headcount.

Usage analytics in the Enterprise Admin Console gives session, token, and estimated-cost counts per user, conversation, and model. The counts contain no prompt, response, or file content. An administrator enables them with the **Report desktop usage to this organization** switch on the **Telemetry & updates** page, which is off by default.

Users' apps report new counts only while the switch is on, and Anthropic stores what they report. Turning the switch off stops new reports but doesn't delete counts that Anthropic has already received. An administrator can delete the stored counts as a separate action, and Anthropic keeps a record of that request.